**Polling an MCP server less often**

A client that wants fewer repeated checks against a Model Context Protocol (MCP) server can have the server announce its updates as they happen. With those announcements arriving, the polling interval can be relaxed, but polling should stay in place, because some messages may never be sent or may never arrive, especially when the transport reconnects. The feature that offers this trade is MCP's change notifications, which are best effort and opt-in. Under protocol version 2026-07-28 a client subscribes to them through a `subscriptions/listen` request.